Personal keys and service account keys are valid credentials for the Claude Code Analytics API on one condition: the key must be scoped to the organization. Such a key gains no extra rights by calling this Admin API endpoint. A personal key has the permissions of its user, and a service account key has the permissions of its service account. A key of either kind that is scoped to a single workspace does not work.